**`client.Beta` and `Betas` in the Claude C# and Go SDKs**

`client.Beta` is the namespace through which the Claude C# and Go SDKs call the Claude API with beta (experimental) features enabled, and `Betas` holds the beta names that the SDK sends in the `anthropic-beta` header. Both identifiers start their beta part with a capital B. C# assigns the list like this:

```csharp
Betas = ["feature1", "feature2"]
```

Go uses a typed slice:

```go
Betas: []anthropic.AnthropicBeta{"feature1", "feature2"}
```